**Q: If I put a cache lifetime in an agent's frontmatter in Claude Code, that always wins for that agent, right?**

Not always. The field you mean is `experimental.cacheTtl`, which Claude Code 2.1.248 added to agent frontmatter. It sets a per-agent prompt cache TTL (time to live, meaning how long the cached prompt is kept), and it takes one of two values: `"5m"` or `"1h"`. Claude Code uses this per-agent value only when no subagent TTL setting is configured. If a subagent TTL setting does exist, the frontmatter value is not the one that applies, so check for such a setting first when the agent's `experimental.cacheTtl` seems to have no effect.